**Headers the SDKs add for customer-owned storage calls**

The Anthropic Go, Java, PHP, Ruby and Rust SDKs handle part of the request setup for Admin API calls that configure customer-owned storage in Enterprise Frontier Safeguards (beta). Each of these SDKs attaches your credential and the `anthropic-version` header without extra code. For External Storage requests, which work with Anthropic's record of your bucket, the SDK also adds `anthropic-beta: efs-2026-10-01`. That automatic beta header does not extend to workspace requests that set `inference_data_privacy`.